A null `auth_token` is a billing risk when the Anthropic SDK is used with Claude Platform Linked billing (beta). In Python, the customer's OAuth access token is passed like this:

```python
client = anthropic.Anthropic(auth_token=customer_access_token)
```

If `customer_access_token` is null because your lookup found nothing for that customer, the SDK might fall back to your own credential, and the request would bill you. Stop before this line runs whenever the lookup comes back empty.